Two rows, $1,164 USD for `CC-4410` and $650 USD for `null`, are what a sample month looks like when grouped by the `cost_code` tag alone. The `null` row pools everything lacking a value: $500 outside any claude.ai project and $150 from an untagged project. Adding project as a second grouping separates these, giving each project and value pair with usage or cost its own row. This is how Claude Enterprise's beta project and project tag reports behave in the Usage and Cost Analytics API.